The cluster behind a wedding-planning app hosts self-hosted Claude Managed Agents on Kubernetes, and its maintainer has just finished the mail settings. He wants a trial message sent from inside the running deployment, without starting a separate pod that carries a mail client.

The `check-mail` subcommand of the `cma-server` binary does this through `kubectl exec`:

```bash
kubectl -n cma-server exec deployment/cma-server -- /usr/local/bin/cma-server check-mail \
  -config /etc/cma-server/config.yaml -to user@example.com
```

He swaps `user@example.com` for a recipient's real address and repeats the command for every recipient. The output says whether the SMTP server accepted the email. One exception affects the names in the command: if his values file has `earlierNames: true`, the object and command names can differ from those shown, and he needs to use the earlier names instead.